**I see two credentials mentioned for workers on a self-hosted Claude Managed Agents server: an environment key and a "work item's secret." Aren't they interchangeable?**

They aren't, and the difference is how much each one unlocks. The server accepts `ANTHROPIC_ENVIRONMENT_KEY`, the key that the admin CLI prints when it creates an environment, for every session in that environment. A work item's secret is accepted for exactly one session.

In production, each session runs in its own container, and that container needs access to its one session only. So it receives the work item's secret and must never be given the environment key. Write the secret to a file that only the container's user can read, and set `ANTHROPIC_WORK_SECRET_FILE` to its path. The environment key goes to the process that polls for work.